Which Claude models can reason about tool results mid-loop while running on a manual thinking budget? Claude Haiku 4.5, Claude Opus 4.5, Claude Sonnet 4.5 and Claude Sonnet 4.6 can, provided the Claude API request turns on manual extended thinking and adds one beta header. Availability differs: Claude Sonnet 4.5 is retired apart from Amazon Bedrock (`bedrock-runtime`), and Claude Opus 4.5 is deprecated on Anthropic-operated platforms. The header is `interleaved-thinking-2025-05-14`. It is deprecated on Claude Sonnet 4.6, a model that also offers adaptive thinking with automatic interleaving.